**Certificate renewal schedule for a Docker Compose tunnel**

The certificate renewal schedule is a daily job that renews the 90-day server certificate of a Claude Enterprise MCP tunnel installed with Docker Compose. It is required with the **Setup token** option and with the **Your own CA** option. Run it as a user with access to Docker, for example through cron, and raise an alert when it fails. Installs on the **Your own server certificate** option are the only ones that skip it.